In the cold-start-interview skill of the litigation-legal plugin (anthropics/claude-for-legal), the recorded role routes the rest of setup. The value `in-house` runs the In-house path, Pillars 1–3, which covers reserves and board memos, and skips the firm-associate and solo parts. The value `firm-associate` runs the Firm-associate path, Parts A–D, which covers case theory and seed briefs. It skips the in-house questions on portfolio, outside counsel and board memos, as well as the solo caseload and economics questions. For `other`, the skill asks for a one-sentence description and picks the closest branch.